**Reading user data with Zoom's classic OAuth scopes**

An OAuth scope is a named permission that an app requests, and Zoom ties each scope to a list of APIs. The Zoom plugin for Claude, a partner-built plugin in the GitHub repository anthropics/knowledge-work-plugins, keeps a reference to the classic scopes at `partner-built/zoom-plugin/skills/oauth/references/classic-scopes.md`.

The main read scope for users is `user:read`, described as "View your user information". Fifteen APIs belong to it. Six concern the user record and its state: Get a user, List users, Get user summary, Get user settings, Get user permissions and Get a user presence status. Three more are Get a user's token, Check a user email and Check a user's PM room. Four deal with related people and devices: List user assistants, List user schedulers, List a user's collaboration devices and Get collaboration device detail. The last two are Get meeting summary templates and Get Meeting Template detail.

Its administrative counterpart, `user:read:admin`, carries the description "View all user information". The wording moves from "your" to "all", but the list holds the same 15 APIs.

Write access does not fully replace read access. `user:write` and `user:write:admin` contain many read calls, among them Get a user, List users, Get user settings, Get user permissions, Get user summary and Get a user's token. Three calls are missing from both write lists: Get a user presence status, Get meeting summary templates and Get Meeting Template detail. Those appear under `user:read` and `user:read:admin`.

At the small end sits `user_info:read` ("View user info"), whose list has one entry, Get a user.